An outside counsel reviewing two clients' proprietary desktop products finds the same LGPL library in both and is tempted to give identical advice. The `oss-review` skill in the ip-legal plugin of Anthropic's claude-for-legal repository makes the severity rating depend on how the library is linked. Static-linked LGPL, combined into one binary with a proprietary product, is rated 🔴 Critical. Dynamic-linked LGPL, which stays separable at runtime as a shared library, is rated 🟢 Low. In the skill's words, "Same license, opposite rating."

It warns that writing "LGPL — weak copyleft, linking rules vary" without doing the linking analysis "is the answer that gets an engineer sued." Claude is therefore told to ask or determine how each copyleft dependency is consumed. If one client links statically and the other dynamically, their two memos land at opposite ends of the scale.